# Decision Guide: What `/productivity:update` Does with Each Kind of Task

The `update` skill of the productivity plugin, published in Anthropic's anthropics/knowledge-work-plugins repository, prescribes a response for each state a task can be in relative to `TASKS.md`, the plugin's markdown task list. One rule covers every case: Claude is told never to auto-add tasks or memories without user confirmation.

**Is the task in an external tool but not in `TASKS.md`?** Claude offers to add it. External source links are preserved when available.

**Is it in both places?** It is skipped. Matching is by fuzzy title, so minor wording differences still count as a match.

**Is it only in `TASKS.md`?** It gets flagged as potentially stale.

**Was it completed externally while still in the Active section?** Claude offers to mark it done. For these four cases, Claude presents a diff and the user decides what to add or complete.

**Is it an Active task that is past its due date, has been in Active for 30+ days, or names no person and no project?** Any of these conditions puts it in triage. The user can mark it done, reschedule it or move it to Someday.

**Is it a commitment that was never written down as a task?** Only `--comprehensive` mode compares recent activity with `TASKS.md` to find these. It surfaces untracked action items such as promises made in chat or email, or a recurring meeting whose project has no active tasks, and the user picks which ones to add. This mode always runs interactively.

On timing, the skill describes itself as safe to run frequently, since it only updates when there is new information.